Yusuf administers Claude for a publishing house where editors already rely on dozens of installed skills and plugins. He wants to switch on the security check for outside add-ons but has put it off for weeks, afraid that half the editorial toolkit will be blocked on a deadline day.

He can enable skill and plugin scanning, the malicious-content check on Claude Enterprise plans, without that disruption. Skills and plugins that were in the organization before scanning was turned on are outside its scope. They keep working, so nothing the editors already use stops when the setting changes. The same rule means Yusuf shouldn't treat those older items as checked: they weren't scanned. From the moment scanning is on, new uploads and edits are what get reviewed.